**Decision guide: acting on an AI Policy Check**

An "AI Policy Check" is the report that the policy-monitor skill of the AI Governance plugin (`ai-governance-legal`) produces in direct query mode, after comparing a proposed AI practice with the current AI policy. Its sections cover what's covered, what's missing, what conflicts, the use case registry and timing.

**What does the bottom line say?**
It opens the report and is one of POLICY UPDATE REQUIRED, ADVISABLE or NO UPDATE NEEDED.
- REQUIRED, practice not yet live: update the policy before launch.
- REQUIRED, practice already running: update it immediately.
- ADVISABLE: the practice can proceed, and the update waits for the next policy refresh.

**Is something missing?**
Each missing item shows the current policy text or "Silent", gives the legal, reputational or expectation reason that it matters, and supplies suggested language for a named section.

**Does something conflict?**
One side has to move, and Claude is told to say which. Usually the practice adjusts to the policy. Otherwise the policy moves to a defensible new position. Silently accepting both is ruled out.

**Is the policy the side that moves?**
When the position is genuinely changing and not just extending, the draft should be explicit about it, for example: "This update reflects that we now use AI in [new category] — the previous language did not cover this."

**Can the team keep the new wording?**
The skill warns against commitments that the team can't keep. A single automated workflow, once shipped, breaks a promise such as "we always have a human review AI outputs".